A knowledge management lawyer is cataloguing the tools available for firm data questions in Claude and needs the precise names. The Litera connector for Claude includes six tools with the `foundation__` prefix:

```
foundation__nl_search
foundation__get_table
foundation__get_client_by_id
foundation__get_matter_by_id
foundation__get_packet_by_id
foundation__get_person_by_id
```

It also has two Foundation 365 tools and one Foundation Finance tool:

```
foundation365__list_clients
foundation365__search_matters
foundation_finance__search_foundation_finance
```

Litera describes Foundation 365 as a way to list clients, search matters, and understand relationships, and Foundation Finance as a way to ask about collections, billing, and other financial data. His catalogue should record that the Foundation tools require the matching Litera Foundation products and that the tenant administrator decides which capabilities are enabled.